Mei is building a dashboard that displays scripted Claude Code runs. When Claude hands work to a subagent, her view shows a gap: nothing of what that subagent wrote or reasoned appears. Claude Code leaves out the text and thinking blocks of a foreground subagent unless asked for them.

The flag `--forward-subagent-text`, available in Claude Code v2.1.211 or later, puts those blocks into the output stream. They arrive as `assistant` and `user` messages with `parent_tool_use_id` set, which lets her rebuild each subagent's transcript. The flag needs both `--print` (`-p`) and `--output-format stream-json`:

```bash
claude -p --output-format stream-json --verbose --forward-subagent-text "query"
```

If editing the command line is awkward in her setup, the environment variable `CLAUDE_CODE_FORWARD_SUBAGENT_TEXT` turns on the same behavior.